**The 100 MB and 2-hour limits in Zoom Scribe**

A file size cap of `100 MB` and a duration cap of `2 hours` are the current limits that the API spec sets on one Zoom Scribe mode, as reported by the Scribe runbook in the Zoom plugin for Claude. The mode they apply to is fast mode, which is meant for a single short file where the caller wants JSON back immediately. Work involving many files, long recordings or archive-style processing is better served by Scribe's other option, batch mode.